**I'm defining a scheduled Claude agent in a file for `ant apply`. Where does the prompt go, and can I skip it?**

You can't skip it. A scheduled deployment in Claude Managed Agents (beta) requires at least one initial event, which is what starts the work in each session the schedule launches. That event is either a `user.message` or a `user.define_outcome`.

In a deployment file for `ant apply`, write the prompt as the text below the frontmatter, and that text becomes the `user.message`. With the Python SDK, the equivalent goes in `initial_events`:

```python
initial_events=[
    {
        "type": "user.message",
        "content": [{"type": "text", "text": "Summarize yesterday's tickets."}],
    },
],
```